**Q: Fixed my collector. How do I get the Claude API exporting spans to the disabled destination again?**

With the cause fixed, work through these steps in the Claude Console:

1. Go to the OpenTelemetry settings page and make sure the **Workspace** filter shows **All**.
2. Click the destination, which is the entry for your OTLP endpoint.
3. Use **Send test** to check that the fix worked.
4. Click **Enable**.

Span export resumes within roughly a minute. The **Delivery** column may keep showing **Failing** with the earlier error until the next delivery happens, so that label right after enabling doesn't necessarily point to a new problem.